Five values describe where the geometry for a line of a customer's request for quote comes from: `C2` means a drawing, `C1` a STEP file, `B` a prior part, `A` text only, and `none` is the remaining option. The value is stored in the line's `geometry_path` on an intake form that also keeps missing and ambiguous items apart and notes how each tolerance was read. A multi-attachment package is treated as a single inquiry. In Claude for Manufacturing, this extraction is step 2 of the `rfq-to-quote` skill.